**Two teams here run Claude MCP tunnels on Docker Compose, and their token rotation steps look nothing alike. Is one of them wrong?**

Probably neither. MCP tunnels on Claude Platform (research preview) have two rotation paths, depending on how the tunnel was installed.

With programmatic access, you increment `--token-version` in the `setup` service of `docker-compose.yaml` and re-run the setup component. Without programmatic access, you open the tunnel detail page in the Claude Console and click **Rotate token**. That click invalidates the current token immediately, so update every host promptly.

The paths meet at the end. Set `TUNNEL_TOKEN` to the new value, then restart the cloudflared container from inside the `mcp-tunnel/` directory:

```bash
docker compose up -d cloudflared
```